**Q: Card declined on a Claude purchase. What usually causes this?**

Six factors commonly contribute to a decline when paying Anthropic for Claude:

- The billing location isn't on Anthropic's list of supported billing locations.
- The billing address doesn't match the one your bank has on file.
- 3D Secure (3DS) verification, an authentication step that some transactions require, wasn't completed.
- The payment method isn't accepted, as with PayPal or Venmo.
- The payment method lacks sufficient funds for the total amount.
- A temporary technical issue or network disruption interrupted the payment.

Anthropic doesn't get detailed decline reasons from issuing banks, so check these one at a time and ask your bank about your specific decline.